**Q: Is there a Claude Code hook that runs when a turn gets cut off partway? I'd like to log whether somebody stopped it by hand or something else did.**

There is: the `Interrupt` hook event. Claude Code 2.1.335 introduced it on December 3, 2026. A hook event is a moment in a session at which your hooks run, and this one fires when a turn is interrupted.

The event also answers your second question, because it says what stopped the turn. It distinguishes three causes:

- a person
- another session
- the system

A hook on `Interrupt` can therefore record interruptions by people separately from those caused by another session or by the system. You need version 2.1.335 or later, which `claude --version` will confirm.